**How the Claude Compliance API represents one turn of a local session**

A local session transcript is made up of user turns and assistant turns. The Claude Compliance API reads such a transcript through the "Retrieve local session messages" endpoint:

```
GET /v1/compliance/apps/sessions/local/{local_session_id}/messages
```

One turn in that transcript, whether it belongs to the user or to the assistant, is represented by an object called `MessageListResponse`.